Origin decides whether a link shared between agents can be loaded. If one agent in a Claude Managed Agents (beta) multiagent session found the URL as a search result's address and passes it along, the receiving agent's `web_fetch` can open it, because it entered through an accepted source. Directly called custom tools are accepted too, unless the result is marked `is_error: true`. That includes the case where the tool just returns its input, so that Claude authored the text containing the URL.